A width of 96px and a height up to roughly 140px keep a GIF character on the 135×240 portrait screen of Anthropic's desk pet for Claude. Transparent margins use up screen space and make the sprite smaller, so the crop should sit tight around the character. Resizing can be left to a script: given source GIFs of any size, it outputs a set 96px wide with one consistent character scale across all states. That script is `tools/prep_character.py` in claude-desktop-buddy.